**Cost and usage reporting in the Claude Console**

An organization that calls Claude through the API has two related questions to answer: how much is it using, and how much is it spending? The Claude Console answers them on two separate pages, both built to help manage API usage and its costs. The Usage page is at platform.claude.com/usage, and the Cost page is at platform.claude.com/cost.

Access depends on a person's role in the Console. Users with the Developer, Billing, or Admin role can see Usage and Cost reporting.

The Usage page deals in consumption. It breaks API usage down along three dimensions: the model, the date and time, and the API key. Its bar chart can be explored in finer detail, because clicking into the bars brings the data to hour and minute granularity.

The Cost page deals in spending. It can show costs for one model at a time or for all models combined, it reports costs for specific months, and it includes a daily cost chart that shows spending over time.

One dimension is missing from both pages. The reporting currently cannot break down usage or cost by individual users. A manager who asks how many tokens went through a given API key last month can find the answer on the Usage page, while a manager who asks how much a particular Console user consumed or spent will find no per-user breakdown on either page.